`pagination.Page` and `pagination.PageCursor` are the two generic types in which the beta user and workspace `List` methods under `client.Beta.Organization` return results in the Anthropic Go SDK. `*pagination.Page[...]` comes from `Users.List`, `Workspaces.List` and `Workspaces.Members.List`. `*pagination.PageCursor[...]` comes from `Workspaces.RateLimits.List` and `Workspaces.ServiceAccounts.List`. The element type in brackets depends on the resource being listed.

```go
// Users.List                      *pagination.Page[anthropic.BetaOrganizationUser]
// Workspaces.List                 *pagination.Page[anthropic.BetaWorkspace]
// Workspaces.Members.List         *pagination.Page[anthropic.BetaWorkspaceMember]
// Workspaces.RateLimits.List      *pagination.PageCursor[anthropic.BetaWorkspaceRateLimit]
// Workspaces.ServiceAccounts.List *pagination.PageCursor[anthropic.BetaServiceAccountWorkspaceMember]
```